Marek maintains a desktop accounting application in Microsoft Visual Studio 2022. A colleague mentioned using Claude Code inside her editor, so he spent his lunch break hunting for a matching add-on and found nothing.

He found nothing because Claude Code currently has no integration with Microsoft Visual Studio 2022. The similar name is easy to trip over: VS Code is supported, while Visual Studio is not. The IDEs that Claude Code supports fall into two families. The first is VS Code, together with Cursor and other VS Code forks. The second is JetBrains, which covers IntelliJ, PyCharm and the other JetBrains IDEs. If Marek wants Claude Code integrated with his editor, he needs to work in one of those supported IDEs.